**Q: Who decides how long an MCP webhook subscription lives? I asked for one TTL and want to know whether I can count on getting it.**

You suggest, and the server decides. In SEP-3415, the MCP Events Extension (created 2026-10-05, Final), the client suggests the TTL (time to live) and the server's grant is authoritative, so plan your refreshes around the granted value.

The grant SHOULD only shorten your suggestion. This "less than or equal" rule keeps the server from delivering past the lifetime your client expects. One exception applies: a server may clamp a suggestion up to its own minimum, which protects it from refresh storms.

The client gets to suggest because it knows its own lifetime best. SIP `Expires` and WebSub `lease_seconds` are the precedents.